For a thread in a dynamic workflow run, `session.thread_status_terminated` is the sign that the thread is done. Claude Managed Agents (beta) delivers it on the session's primary stream. It leaves open whether the thread returned a result, and no event at all records the result that the thread hands to the workflow. Don't read a status of `idle` as the end, because an idle run thread can still continue.